# Timeline of a CDN-loaded Zoom Video SDK for Web page

This timeline follows one browser app from server setup to the middle of a session, applying the guidance of the video-sdk/web skill in the Zoom plugin (Anthropic's knowledge-work-plugins repository).

**At server setup.** For optimal performance and HD video, the server is configured to send `Cross-Origin-Opener-Policy: same-origin` and `Cross-Origin-Embedder-Policy: require-corp`, the headers tied to SharedArrayBuffer. SharedArrayBuffer is elective as of v1.11.2 and not strictly required.

**At page load.** Code in `<script type="module">` may run before the CDN copy of the SDK has loaded. A helper polls at 100 ms intervals until the CDN export `WebVideoSDK` is defined, and it rejects once the timeout passes.

```javascript
function waitForSDK(timeout = 10000) {
  return new Promise((resolve, reject) => {
    if (typeof WebVideoSDK !== 'undefined') {
      resolve();
      return;
    }
    const start = Date.now();
    const check = setInterval(() => {
      if (typeof WebVideoSDK !== 'undefined') {
        clearInterval(check);
        resolve();
      } else if (Date.now() - start > timeout) {
        clearInterval(check);
        reject(new Error('SDK failed to load'));
      }
    }, 100);
  });
}

await waitForSDK();
const ZoomVideo = WebVideoSDK.default;
```

**At session start.** Five steps run in a strict order, and violating it produces silent failures: create, initialize, join, get the stream, start media.

```javascript
const client = ZoomVideo.createClient();
await client.init('en-US', 'Global', options);
await client.join(topic, signature, userName, password);
const stream = client.getMediaStream();
await stream.startVideo();
await stream.startAudio();
```

**When someone arrives.** The `user-added` event fires, and the app calls `client.getAllUser()` and renders video for users with `bVideoOn === true`.

**When the user shares a screen.** The app first asks `stream.isStartShareScreenWithVideoElement()`. If the answer is true, `stream.startShareScreen()` receives a video element, written as `video as unknown as HTMLCanvasElement`; otherwise it receives a canvas element.

**When someone leaves.** The `user-removed` handler cleans up that participant's video with `stream.detachVideo(payload[0].userId)`.